**Q: Claude Code cloud scheduled tasks: what does each run execute as?**

Each run executes as a cloud session, meaning a Claude Code session on cloud infrastructure rather than on your machine. That holds for both kinds of run that cloud scheduled tasks cover: scheduled runs and triggered runs. Cloud scheduled tasks are therefore one more way to start a cloud session, next to the browser, the mobile app, the Desktop app, and the terminal. Like any cloud session, a run uses a cloud environment, the saved configuration for network access, environment variables, and setup scripts, and it counts toward your plan's usage limits.